An account rep must explain to a buyer why a part costs much less apiece in the larger lot than in the smaller one. She needs to understand the gap herself before the call.

Setup accounts for it. The quote-build skill in Anthropic's Claude for Manufacturing plugin says that setup does not scale: it is the same cost spread across more units, which the skill calls "the entire reason unit price drops with volume."

In Step 5 the skill therefore recomputes setup amortization, the spreading of setup cost over the units made, at each quantity the customer asked for. It shows the setup contribution per unit at each of these quantity breaks so that the spread between prices can be explained. The rep gets the reasoning from the internal workings, since the customer quote carries no hours figures or rate values.